A museum's audio-guide app asks Claude to write short commentary for each exhibit. The developer wants a record of every request in her monitoring dashboard, and she assumes she has to wrap each call in logging code of her own.

That wrapper is unnecessary, because the Anthropic SDK supports OpenTelemetry tracing and can emit a span, a trace record, for each request that it sends. What her application must supply is a tracer provider, the OpenTelemetry object that creates spans and hands them to an exporter. The SDK picks up the provider that the application registers, so her calls to `client.messages.create(...)` stay exactly as written.

Order matters. Registration has to happen before the first call that she wants traced. In Python, that means running `trace.set_tracer_provider(provider)` ahead of the first exhibit request.